**Frontify plugin for Claude: searching and generating creative**

The Frontify plugin for Claude supports plain-language requests. According to its listing in the Claude marketplace, a user asks in ordinary words to search three kinds of material: brand guidelines, assets and templates. The plugin also lets the user generate on-brand creative. The listing ties that generation to approved templates, which serve as the starting point for the creative.